`BaseHookInput` and `Settings`, two types in the Claude Agent SDK for TypeScript, each gained fields in version 0.3.345. `BaseHookInput`, the base type for the input that hooks receive, got `model` and `context_window`, and both are optional. The `Settings` type got `permissions.webFetchAllowRulesSkipAsk` and `sandbox.allowManagedExcludedCommandsOnly` in the same release.